**A colleague told me that our own bucket is optional for Transcripts in Enterprise Frontier Safeguards. We're on Claude Models on Google Cloud (Anthropic managed). Does that apply to us?**

It doesn't. Your colleague is describing Claude Platform, where customer-owned storage is optional for Transcripts and Safety Cases. On Claude Models on Google Cloud (Anthropic managed), Enterprise Frontier Safeguards (EFS, in beta) requires a bucket in your own cloud account for Transcripts (readable copies of prompts and responses) and for Safety Cases (which your team reviews). It also requires that bucket for Sealed Safety Data, the prompts, responses, and model reasoning encrypted in Anthropic's format.